How much would a Claude app's new eval add to the repo? The answer the user sees is an actual count, gathered before any commit option is offered. It covers the runner and input files at whatever paths they occupy, plus the files and bytes under `.claude/hillclimb/<flow>/`, taken both with and without `traces/`. Collecting these figures is the first action of the "Make it durable" step in `/claude-api build-eval`.